**`messages` excludes some responses in an async tool loop**

`messages` carries the conversation in a Claude Messages API request, and with async tools one kind of response is left out of it. Two conditions identify that response. First, it contains a `server_tool_use` or `mcp_tool_use` block with no result, meaning that no later block uses its `id` as `tool_use_id`. Second, its `stop_reason` is neither `pause_turn` nor `tool_use`; `max_tokens` is an example. When both conditions hold, the loop doesn't add the response to the history that it sends next.